`BetaManagedAgentsTextBlock` shows how beta objects are built in v13 of the Claude API C# SDK (API version `2026-10-21`): the required one-value `Type` property is deleted from the initializer. A class with a single required property remaining also gets a constructor taking that value. A class with none remaining is created with an empty argument list.

```csharp
new BetaManagedAgentsTextBlock { Text = "Hello Claude!" };
new BetaManagedAgentsTextBlock("Hello Claude!");
new BetaManagedAgentsAlwaysAllowPolicy();
```